Fresh files showing up under `slab/` in a new Amazon S3 bucket look like success to the on-call engineer at a farm equipment marketplace. He drafts a ticket to delete the previous bucket that afternoon.

The ticket is premature. With customer-owned storage for Enterprise Frontier Safeguards (EFS), which is in beta on Claude Platform, a move between buckets doesn't take effect right away. New Sealed Safety Data can still go to the old bucket for a while, even after objects arrive in the new one. Removing the old bucket, or Anthropic's access to it, too early can lose new data.

He keeps both until everything in the old bucket is past the retention period and the bucket is no longer listed under **Storage destinations** in the Claude Console.